With the application sent, the developer of a ferry operator's internal incident-log summarizer moves the task to "blocked" and plans to ignore it until an email arrives. The tool runs on Claude Platform on AWS.

Two things argue against ignoring it. First, Anthropic emails the decision on an Enterprise Frontier Safeguards (EFS, in beta) application, but on Claude Platform on AWS and Claude Models on Google Cloud (Anthropic managed) the email might not reach him. He should check the Verification Portal too, where the application's page shows when to expect a decision and anything he needs to answer or try again. Second, the wait is working time. If the company plans to accept the EFS terms, it should prepare for the program requirements now, since meeting them can take time.